`user_location` tells the Claude API web search tool roughly where the user is so that results are localized. Its `type` must be `approximate`, and at least one of four other fields is required: `city` for the city name, `region` for the region or state, `country` for a two-letter ISO 3166-1 alpha-2 code, or `timezone` for an IANA time zone ID. An unsupported country code is rejected with a 400 error.

```json
{
  "type": "web_search_20250305",
  "name": "web_search",
  "user_location": {
    "type": "approximate",
    "city": "San Francisco",
    "region": "California",
    "country": "US",
    "timezone": "America/Los_Angeles"
  }
}
```